Identifying the cheapest-to-deliver bond for a bond future is one of the jobs covered by the Bond Pricing category (`~~bond-pricing`) of the LSEG Financial Analytics Plugin. That category holds two tools from the LFA MCP Server of London Stock Exchange Group (LSEG). One is `bond_price`, for bonds. The other handles futures: besides the cheapest-to-deliver result, it gives the fair value, delivery basket, conversion factors and contract DV01. Its name is `bond_future_price`.